# Short-answer exam: exceptions in the Compliance API

These questions concern Anthropic's Compliance API, which gives organizations programmatic access to Claude activity and content. Each one targets a case where the usual pattern does not hold. Model answers follow the questions.

**1. A script authenticates every call with a Compliance Access Key. Name an operation it cannot perform that way.**

Reading a flagged message. That operation takes an access token in place of a key, so neither a Compliance Access Key nor an Admin API key is the right credential.

**2. Which credentials do the Safety Case endpoints accept?**

Some Compliance Access Keys and Console Admin API keys. The word "some" matters: holding one of these keys does not by itself establish access.

**3. Set aside the Activity Feed, the Safety Case endpoints, and flagged messages. What do the other endpoints require?**

A Compliance Access Key that carries the scope relevant to the endpoint.

**4. A Claude Enterprise user starts a Cowork session in the claude.ai mobile app. Is the session local or remote, and where does it run?**

It is remote. Cowork sessions started from claude.ai on web or mobile run in the cloud in Anthropic-managed environments, and the remote session endpoints return their transcripts.

**5. Must a Claude Tag session started in Slack run in an Anthropic-managed environment?**

No. It is a remote session, and a self-hosted runner pool is also a possible place for it to run.

**6. An engineer argues that the execution location of a session in the new projects experience decides which endpoints hold its transcript. Evaluate the claim.**

The claim is wrong. Sessions in the new projects experience are remote wherever they run, so the remote session endpoints are the ones to query.